`user_actor`, `anthropic_actor` and `scim_directory_sync_actor` are values of `actor.type` in Compliance API activities, and the value determines which actor fields exist. When it is `user_actor`, both `actor.user_id` and `actor.email_address` are present. Some types, `anthropic_actor` and `scim_directory_sync_actor` among them, come without `actor.ip_address` and `actor.user_agent`. Code that processes the Activity Feed should inspect `actor.type`, the discriminator, before it accesses any of these four fields.